According to the gotchas file of the grant-rfp-writer skill in Anthropic's small-business plugin, a missed grant report can cost an organization its next award and sometimes claws back the current one. The file rates dropping post-award obligations as a more common failure than losing the bid. Its explanation is that the work feels finished once the proposal has been submitted.